**Q: We audit Claude Code usage through the Compliance API. Is there an event for when someone changes which plugin marketplaces they use?**

Yes. The activity feed at `GET /v1/compliance/activities` has the type `claude_code_user_marketplaces_updated` (object name `ClaudeCodeUserMarketplacesUpdated`). It records that a user's Claude Code plugin marketplace selections were updated on Anthropic servers. Three fields describe the change. `keys_written_count` is the number of marketplace selections that were added or whose source changed. `keys_deleted_count` is the number of selections removed. The boolean `deleted_all` is true when all of the user's marketplace selections were removed in a single request. Both counts are optional and may be null. To fetch only these events, filter by type:

```
GET /v1/compliance/activities?activity_types[]=claude_code_user_marketplaces_updated
```